**Quick inventory check: which Claude apps generate local sessions for the Compliance API, and does the login matter?**

The login matters: a local session runs on a user's machine while that user is signed in with their Claude Enterprise account. The products are:

* Cowork in Claude Desktop
* Claude Code in the terminal, Claude Desktop, or an IDE extension
* The Claude Science desktop app
* Claude for Microsoft 365 (Excel, PowerPoint, Word, Outlook)
* The Claude add-ins for Google Docs, Google Sheets, and Google Slides
* The Claude in Chrome extension, for its classic side panel and scheduled shortcuts

Coverage is stable for Cowork, Claude Code, and Claude for Microsoft 365, and in beta for the rest. Organizations with HIPAA readiness enabled get only Cowork and Claude Code local sessions.